**Q: I noticed `create_transfer_draft` and `create_beneficiary` among the Pliant connector's tools. So Claude can send money out of our Pliant account?**

According to Pliant's listing in the Claude marketplace, it cannot. The security statement says: "The connector cannot transfer money or initiate payments." You read the tool list correctly, since `create_transfer_draft` and `create_beneficiary` both appear on it, but the listing's restriction on transfers and payments is stated alongside those tools. What the connector for this corporate card and spend management platform is described as doing is querying and managing spend, cards, team and accounting data, within your existing Pliant permissions and with your approval required for changes.